Encrypting a workspace's data with a key you supply is a decision that can't be reversed once the key is attached. For the beta Enterprise Frontier Safeguards on Claude Models on Google Cloud (Anthropic managed), the choice is made ahead of saving the workspace, or ahead of creating it if you enable the feature at creation. In the Claude Console, pick your customer-managed key under **Encryption key**.